**Giving a whole company the same guidelines through Claude**

A brand team that wants colleagues across the company to write like marketers can put its voice and tone guidelines into a Claude project and open that project to coworkers. Everyone with access then benefits from the same context, instructions and accumulated knowledge. The capability behind this is project sharing among members of an organization, which is offered on Claude for Work plans (Team and Enterprise).